Test first, then apply: that is the order for rerouting a stopped Kubernetes dispatcher (the manager of sandboxes) in self-hosted Claude Managed Agents during an upgrade from 0.16.0 or earlier. The test is a session read through the new proxy or address, and anything other than `200` means you don't proceed. After it passes, use the chart of the release that is running to apply the change, clearing up a `.spec.replicas` conflict if one appears. Both the old and new releases need the dispatcher settings in their sandbox values files.